Whether an application reaches Claude through the Claude API, through Claude Platform on AWS or through Claude Models on Google Cloud (Anthropic managed), it can give the model reusable packages of domain expertise. On each of the three, the Messages API and Managed Agents both list the capability as Available, and every Claude model works with it. The capability is called Agent Skills.